**I sell on Amazon and think in SKUs. Am I right that Windsor.ai for E-commerce can break my numbers down that way and edit listings too?**

Yes on both counts. The Windsor.ai for E-commerce plugin for Claude includes a skill named `amazon-seller-central`, which analyzes Amazon Seller Central sales and updates listings through Windsor.ai. It is meant for questions about Amazon sales, orders, units, revenue, sessions or conversion by ASIN or SKU, the two kinds of product identifier that it works with. Inventory is also within its scope. Asking for units and conversion by SKU, for instance, is the kind of request that the skill is described as handling.